A newly hired head of security at a hotel group has a list of long-term improvements, each likely to run for several quarters. His instinct is to postpone them until the backlog of vulnerability fixes calms down.

Anthropic's article "Seven security projects for defenders to start now," written by Cybersecurity Lead Michael Moore and dated December 18, 2026, argues the opposite: "All of these projects will take time, which is the reason to start them now." The seven projects are observability, estate map, resilience, patching, security review, incident response, and post-quantum cryptography (PQC). For each one, Moore says to assign three things: a named owner, a budget line, and a metric to track. The head of security can turn this into seven rows, one per project, and fill in a person, a budget, and a measure for each.